The Gmail connector for Claude provides five tools for writing and sending mail, all named in its Claude marketplace listing:

```
create_draft
list_drafts
reply
forward
send_message
```

Two of them, `create_draft` and `list_drafts`, are named for drafts. The other three, `reply`, `forward` and `send_message`, are named for responding to mail, passing it on and sending it. Drafting replies is also one of the functions in the listing's headline.